After his second round of Contracts practice, Omar, a 3L, expected to see how he was trending over time. He got a score and a list of misses but no comparison with his earlier attempt.

That matches how the `session` skill in the law-student plugin of Anthropic's claude-for-legal repository builds its end-of-session report. The report gives:

- the score as X/N with a percentage
- the missed questions, listed with subtopic tags
- the weak subtopics in that session
- what the study plan now recommends next

The pattern versus prior sessions on the subject is added only if the history has 2 or more prior sessions. Omar had just one earlier Contracts session, so the comparison was left out. His third Contracts session, with two prior ones in the history, meets the condition.